Tom manages endpoints at a university research lab. All staff Macs and Windows PCs are already enrolled in the device management system he uses to push browser and Wi-Fi policies, and he would like to push Claude Code's plugin rules the same way.

Claude Code accepts its managed settings, the organization-wide policy that controls which plugins get installed and allowed, through MDM (mobile device management) policies. The format differs by operating system, so Tom prepares two payloads.

For macOS, he delivers a plist whose top-level keys are the settings keys themselves. `extraKnownMarketplaces` and `enabledPlugins` each become a top-level key in the plist.

For Windows, he does not split the keys apart. The whole JSON settings document is stored as a single string in a registry value.

MDM is one of three delivery mechanisms, alongside server-managed settings and the `managed-settings.json` file.